**Q: I heard a South Korean telecom company customized Claude for its customer support. Who was it, and what results did they claim?**

The company was SK Telecom, one of the largest telecommunications operators in South Korea. It trained a custom, fine-tuned Claude model to improve its support workflows. Eric Davis, Vice President of its AI Tech Collaboration Group, gave two figures in Anthropic's July 10, 2024 announcement of Claude 3 Haiku fine-tuning in Amazon Bedrock. Positive feedback for agents' responses increased by 73%, and key performance indicators for telecommunications-related tasks improved by 37%. These numbers are SK Telecom's own report.